**Q: I've scanned the member list twice and can't find a refresh or go-back action for Claude's browser. Missing feature?**

Nothing is missing. The browser use tool (`browser_toolset_20260801`) folds history moves into `navigate`: Claude sends `"back"`, `"forward"`, or `"reload"` in the `url` input.

```json
{ "url": "reload" }
```

Your handler should accept those three keywords first, then treat anything else as an address. Assume `https://` when there's no scheme, load only `http` and `https`, and answer every other scheme (`javascript:`, `file:`, `data:`, `chrome:`, and so on) with an error result.

Use a URL parser for the scheme check instead of a string prefix. The API doesn't filter the URLs Claude opens, so rejecting a bad one falls to your application.